A comic-book studio's dialogue tool talks to Claude through `AnthropicBedrockMantle`, the Python SDK's client for Claude in Amazon Bedrock. A writer asked to try Claude Fable 5.2, and the developer can't find an ID for it among the supported models.

The gap is real. Amazon Bedrock has two endpoints: `bedrock-mantle`, which serves the Messages API and is the one this client calls, and `bedrock-runtime`, home of the `InvokeModel` and `Converse` APIs. Claude Fable 5.2 and Claude Mythos 5.2 are served on `bedrock-runtime` only, so no model string makes them reachable through `bedrock-mantle`.

The studio can call `bedrock-runtime` for Fable 5.2, or stay put with Claude Fable 5.1 (`anthropic.claude-fable-5-1`). Whenever a model is absent from the `bedrock-mantle` list, look at the `bedrock-runtime` models or at "Endpoint availability by models" in the AWS documentation.